**Port 8400, the loopback default and its exception**

Port 8400 carries the plain-HTTP traffic of the self-hosted Claude Managed Agents Compose stack. By default, Compose publishes it only on the Docker host's loopback address, `127.0.0.1`. The default has a gap: under some Docker Engine releases before 28.3.3, machines on the host's local network can reach the port as well. The host carries a second risk, because agent tools run in containers on it. For that reason the stack, which is for development only, belongs on a machine that holds nothing you need to protect.